Amara's agency inspects encrypted traffic at the network edge, and a colleague suggests turning off certificate checks so the terminal coding tool can connect through it. That shortcut conflicts with the required setup.

For the Claude Code command-line tool in Claude for Government (early access), the managed `env` block must set `NODE_TLS_REJECT_UNAUTHORIZED` to `"1"`, which keeps certificate checking on. The place to handle TLS inspection is `NODE_EXTRA_CA_CERTS`. It holds the path to the agency's certificate authority bundle when devices need one, as TLS inspection can require.

```json
"NODE_TLS_REJECT_UNAUTHORIZED": "1",
"NODE_EXTRA_CA_CERTS": ""
```

If her devices need the bundle, Amara replaces the empty string with its path. On devices that need no bundle, the value remains empty. Both variables are required either way, so neither line is removed.